Three Davis tools are found in a Dynatrace plugin on the Claude marketplace. Going by their names, `list_davis_analyzers` lists Davis analyzers, `execute_davis_analyzer` executes one, and `chat_with_davis_copilot` covers chat with Davis Copilot. The plugin that lists them is the Dynatrace MCP Server, which carries a [DEPRECATED] label and a warning that the package is no longer maintained.